A Java project that calls Claude Models on Google Cloud (Anthropic managed) through the beta SDK client needs two artifacts, both at version 3.27.0. Gradle and Maven both work, and the Maven form is:

```xml
<dependency>
    <groupId>com.anthropic</groupId>
    <artifactId>anthropic-java</artifactId>
    <version>3.27.0</version>
</dependency>
<dependency>
    <groupId>com.anthropic</groupId>
    <artifactId>anthropic-java-google-cloud</artifactId>
    <version>3.27.0</version>
</dependency>
```

One command is enough in Go and in C#. Go developers run `go get github.com/anthropics/anthropic-sdk-go/v2/googlecloud`, and C# developers run `dotnet add package Anthropic.GoogleCloud`.